One shell session is the full reach of the quickest way to hand a Claude API key to your tools. Commands run in that session see the key as an environment variable. A shell opened later needs its own setup, and so does Windows. The line that sets the key for the session, under the name `ANTHROPIC_API_KEY`, is:

```bash
export ANTHROPIC_API_KEY="sk-ant-..."
```